A safety coordinator is reviewing a tool that suggests why machines fail. Her worry is a mechanic who reads the top suspect, grabs a wrench, and never scrolls down to a warning about a bypassed guard.

The breakdown-diagnosis skill in Claude for Manufacturing tells Claude that where a failure has a safety implication, it must surface it first, before any diagnosis. A diagnostic suggestion must never precede a safety flag. The skill calls this a done-when condition and its one non-negotiable ordering rule.

Its reasoning matches her concern. A technician reading a ranked list of likely causes is already reaching for tools. If the honest answer is "this guard is defeated" or "that is a stored energy hazard," that warning has to arrive before whatever sends the technician toward the machine, not underneath it.